Receiving live media from Zoom Meetings is what the zoom-rtms skill treats as the standard setup for Zoom Realtime Media Streams (RTMS). That skill, part of the partner-built Zoom plugin in anthropics/knowledge-work-plugins, says the app type for this case is a General App and that it authenticates with OAuth. The webhook event for the Meetings product is this one:

```
meeting.rtms_started
```